**Reference files for evidence and batch ranking in breakdown-diagnosis**

The `breakdown-diagnosis` skill of Claude for Manufacturing loads two reference files from its `reference/` folder at set steps. For Steps 2 to 5 it loads `reference/evidence-sources.md`, which covers the five evidence sources, how to read each one, and the citation rule. For Step 9 it loads `reference/bad-actor-mode.md`, which covers the batch ranking and its coverage traps. Step 9 is the batch mode that ranks all assets by total downtime minutes and by failure frequency.